It would be a mistake to assume that putting an MCP server behind a tunnel in Claude Enterprise settles every security question. A tunnel protects some things, and other things remain. A reviewer who is assessing a deployment, for example one that sends Claude's OAuth token calls through the tunnel, finds that dividing line in the security model for Claude Enterprise MCP tunnels.